**Questions and answers about the policy-starter skill**

*What is it?*
Policy-starter is a skill in the ai-governance-legal plugin of Anthropic's claude-for-legal GitHub repository. It produces a draft AI usage policy for attorney review.

*Which sections can a draft contain?*
The checklist has ten entries. In order they are Scope; Permitted and prohibited uses; Approval and review; Disclosure; Data handling; Training and certification; Incidents and reporting; Enforcement; Review cadence and ownership; and Glossary.

*What does Scope settle?*
It settles three things: the people bound by the policy, such as all staff, certain roles or contractors; the tools covered, such as GenAI only, all AI or specific vendors; and the data that falls inside or outside the policy.

*How does that differ from Permitted and prohibited uses?*
Scope marks the boundary of the policy, while the second entry sorts the uses themselves into approved categories, red lines and the "ask first" cases.

*Can a person who is not a lawyer adopt the draft?*
The skill says no. The practice profile, which is the plugin's configuration for the team, records a Role under `## Who's using this`. When that Role is Non-lawyer, the skill adds this line beneath the draft's header: "If you are not a licensed attorney, solicitor, barrister, or other authorised legal professional in your jurisdiction, bring this draft to your attorney contact ([name from practice profile]) before using any of it. This is a starting draft for their review, not a policy you can adopt."